**The default is not always the right starting level**

A single model can have several sensible starting points. Claude Sonnet 5.5 defaults to `high` on the Claude API, but well-specified agentic coding is advised to begin at `medium`, and latency-sensitive chat at `medium` or `low`. A request that stays silent gets the default regardless of its workload, and the default itself differs from model to model. Both facts lead to the same practice: decide on a level for the particular model and job, then set `effort` explicitly instead of inheriting it.